**Python MCP client: I have `resource = result.contents[0]`. What's the pattern for turning it into a usable value?**

Check the content class first, then branch on the MIME type:

```python
if isinstance(resource, types.TextResourceContents):
    if resource.mimeType == "application/json":
        return json.loads(resource.text)

    return resource.text
```

This code goes at the end of the `read_resource` function in a Python MCP (Model Context Protocol) client, after the resource has been read from the server. The `isinstance` test confirms that the item is `types.TextResourceContents`. When `resource.mimeType` equals `"application/json"`, `json.loads` parses `resource.text`, which requires `import json`. Any other text resource falls through to the last line, where `resource.text` is returned unchanged.